Augment Code and Anthropic's webinar "Scaling development with remote agents" covers both architecture and implementation. On architecture, it gives a behind-the-scenes look at the infrastructure and technical challenges of building remote agents (AI agents that run in the cloud) at scale. On implementation, it shows actual prompts, techniques and workflows, which its description says work in production environments and are "not toy examples".